Right after lunch, Annika linked her publishing company's GitHub account to the Claude Code dashboard on their Enterprise plan. An hour later the pull request figures are still blank, and she is hunting for an import button she assumes she missed.

What she set up is contribution metrics, a public beta feature for Team and Enterprise organizations that compares code shipping activity with and without Claude Code. Once setup is finished, the metrics begin populating automatically, so she has nothing more to trigger. The delay is normal: data can take up to 24 hours to appear, and the dashboard currently processes data once daily. Annika's best move is to look again tomorrow. If the view stays empty, she should confirm that the Claude GitHub App is installed and that her team has started using Claude Code.